**Q: PHI in an EFS workspace: allowed or not? If not, where does it go?**

Not allowed. Enterprise Frontier Safeguards (EFS), in beta on Claude Platform on AWS, isn't a HIPAA-eligible service, and your Business Associate Agreement (BAA) doesn't extend to it. Keep protected health information (PHI) out of any workspace that has EFS turned on.

A different workspace isn't the fix. PHI workloads go in a separate organization, one that has HIPAA readiness turned on. Turning on HIPAA readiness requires a BAA with Anthropic, and having that BAA rules out EFS on two other platforms. On Claude Platform on AWS, a BAA alone doesn't prevent you from using EFS.